An entry bundle holds consecutive leaf entries of the Access Transparency transparency log (beta), each preceded by its length as a big-endian `uint16`. The Compliance API serves it as `application/octet-stream` from `GET /v1/compliance/transparency_log/tile/entries/{index}`. Addressing, the partial form, caching and errors are identical to those of hash tiles. Bundles contain event plaintext, namely the canonical bytes of each Access Transparency event, and for that reason the whole transparency log surface requires the Activity Feed's scope.